**Writing the runbook for a signer replacement**

A video-captioning company is drafting an on-call runbook and needs to know what happens, and in which order, when the main signing key is swapped out.

When a new key replaces the ECDSA key of the Access Transparency transparency log (in beta, for eligible customers, on the Compliance API), Anthropic does three things on a single day, the switch date:

- It begins signing with the new key.
- It publishes the release of the `axt-verify` verification tool that carries that key.
- It reissues every organization's latest checkpoint, the signed statement of log size and root hash, under the new key, even for logs that have not grown.

The runbook cannot rely on the tool picking up the key by itself. Every `axt-verify` release has its keys built in and never reads one from the API, so the step for that day is to install the new release.